Guides at a kayak-tour company describe routes in prose, and a PHP app wants each route's stops back from Claude with identical keys. The property is declared as a bare `array`, and the resulting schema says nothing about what belongs inside.

The Claude PHP SDK infers the JSON Schema for structured outputs from property types, and an array's element type has to be declared. Either an attribute or a docblock does it:

```php
use Anthropic\Lib\Attributes\Constrained;
use Anthropic\Lib\Concerns\StructuredOutputModelTrait;
use Anthropic\Lib\Contracts\StructuredOutputModel;

class Stop implements StructuredOutputModel { use StructuredOutputModelTrait; public string $name; }

class Route implements StructuredOutputModel
{
    use StructuredOutputModelTrait;

    #[Constrained(itemClass: Stop::class)]
    public array $stops;

    /** @var Stop[] */
    public array $backupStops;
}
```

Both properties get an `items` schema, because `Stop` is a nested `StructuredOutputModel`. That is the only case in which the SDK adds one. Scalar arrays such as `string[]` or `int[]` go out as an unconstrained `{"type":"array"}`.